Product intent, platform and integration pattern are the three things a query is classified by before any specialized skill of the partner-built Zoom plugin for Claude is chosen. Once that classification is done, the query goes to the minimum set of specialized skills. The classification happens in `zoom-general`, the plugin's triage skill, and these are the first and second steps of the reference file "Interview Answer: Routing with zoom-general" in anthropics/knowledge-work-plugins.